**Q: My Message Batch is submitted through the Claude API. Which URL gives me the outputs, and what format do they come back in?**

Call the Retrieve Message Batch results endpoint:

```
GET /v1/messages/batches/{message_batch_id}/results
```

The only path parameter is `message_batch_id`, a string holding the ID of the Message Batch whose results you want. The Claude API streams the results back as a `.jsonl` file, meaning JSON Lines: one JSON object per line instead of one large JSON document. Every line carries the result of a single request from the batch. Write your client to read the response line by line and parse each line separately, and substitute your own batch's ID into the path before sending the GET request.